**Q: Base URL for Zoom Team Chat calls? And were the paths in the Zoom plugin's list typed up by hand?**

The base URL is `https://api.zoom.us/v2`, according to the Team Chat reference (`references/team-chat.md`) in the partner-built Zoom plugin for Claude, found in anthropics/knowledge-work-plugins.

The paths were not written by hand. The reference says its endpoint methods and paths are generated from the `paths` object of the official Zoom API Hub document. It names the canonical OpenAPI JSON as https://developers.zoom.us/api-hub/team-chat/methods/endpoints.json. A path from the tables, such as `/chat/channels`, goes after the base URL:

```
GET https://api.zoom.us/v2/chat/channels
```